A consultant named Tomás has a client meeting coming up, and the client's operations lead has asked for a picture of how the proposed AWS setup fits together. Drawing the boxes and arrows by hand would take his afternoon, and he worries about getting a connection wrong.

One capability of the Deploy on AWS plugin, from the Claude plugin marketplace, is generating validated AWS architecture diagrams. The output format is draw.io XML, so the diagram arrives as an XML file in the format of the draw.io diagramming tool. The plugin's listing describes these diagrams as validated, which speaks to Tomás's concern about errors. Diagram generation sits alongside the plugin's main job of deploying applications to AWS with architecture recommendations, cost estimates, and Infrastructure as Code deployment.